Some Claude settings should be changed only after a nonprofit's leadership has made a decision about them, so an administrator needs to know which ones those are and where every control sits in the admin console. Both questions are covered in Anthropic's on-demand session for nonprofit administrators, "Claude IT Setup for Nonprofits".